**`inference_data_privacy.human_review` in Update Workspace**

`human_review` is a member of `inference_data_privacy` in the Claude API's beta Update Workspace method (`POST /v1/organizations/workspaces/{workspace_id}`). It sets whether Anthropic's human review applies to the Workspace from now on. Its `type` is `"enabled"` or `"disabled"`, and `disabled` needs Anthropic's approval. When omitted it stays unchanged, and it cannot be null. The request requires the `anthropic-beta` value `efs-2026-10-01`.

```json
{
  "inference_data_privacy": {
    "human_review": { "type": "enabled" }
  }
}
```